**How long does a tool call wait for the person?**

In beta Managed Agents on Amazon Bedrock, a tool call paused by an MCP elicitation (a server's request that a person sign in, consent or otherwise act) never times out and never picks an answer by itself. It holds until answered or until a `user.interrupt` reaches the thread. The window to reply closes if the session is terminated or archived, because such sessions take no events. To release the call, present the request to the person, copy the `agent.mcp_elicitation` event's `id` into `mcp_elicitation_id`, and send a `user.mcp_elicitation_response`.